A finance instructor building teaching slides has a one-word label stuck in the top-left corner of a colored block. She wants it in the exact middle.

Centering takes two settings, one per direction. The PowerPoint XML Reference in the Pitch Agent plugin's pitch-deck skill, from the GitHub repository anthropics/financial-services, shows both in its filled-rectangle example:

```xml
<p:txBody>
  <a:bodyPr rtlCol="0" anchor="ctr"/>
  <a:lstStyle/>
  <a:p>
    <a:pPr algn="ctr"/>
    <a:r>
      <a:rPr lang="en-US" sz="1600" b="1">
        <a:solidFill>
          <a:srgbClr val="FFFFFF"/>
        </a:solidFill>
      </a:rPr>
      <a:t>Label Text</a:t>
    </a:r>
  </a:p>
</p:txBody>
```

Vertical centering belongs to the text body: `anchor="ctr"` on `<a:bodyPr>`. Horizontal centering belongs to the paragraph: `algn="ctr"` on `<a:pPr>`. With both in place, her label is centered top to bottom and left to right. The reference treats such XML as a guide for targeted changes to existing shapes, and says to prefer python-pptx whenever it can do the job.